# Troubleshooting PromptEvaluator Runs

These entries apply to `PromptEvaluator`, the Python class in Claude Academy's "Claude with Amazon Bedrock" course that wraps the prompt evaluation pipeline, including dataset generation and model grading.

**Rate limit errors appear during evaluation.**
Check the concurrency setting. The class supports concurrency to make evaluation faster, and `max_concurrent_tasks` controls it. The course's sample passes 5, but its advice is to start low, at a value like 3:

```python
evaluator = PromptEvaluator(max_concurrent_tasks=3)
```

Adjust the number afterward based on your API quota.

**The run finished and you cannot tell why a case scored as it did.**
Open `output.html` in a browser. The evaluation generates this report, and it lists detailed results for every test case: the score, the reasoning and the actual output that your prompt produced.

**The first score is very low.**
A poor result from an initial prompt is expected. The course's naive prompt for athlete meal plans averaged 2.3 out of 10, and its report showed a 0.0 percent pass rate across 50 test cases. A number like that is a clear baseline to improve from.

**You have a baseline and do not know what to change.**
Apply prompt engineering techniques systematically. The course names four:

- being more specific
- adding output formatting requirements
- using structured prompts
- implementing multi-shot examples

Each one should raise the evaluation score, so rerunning the evaluation after a change gives you measurable progress toward your goal.